A warehouse inventory agent runs on Claude Sonnet 5.5 with up-front reasoning switched off through `thinking: {"type": "between_tools"}`. One session fails with the 400 error saying a thinking block is "bound to a different conversation," and the developer plans to add the recovery setting while leaving the thinking mode alone.

That combination won't work. The `thinking.block_binding` field, a beta control enabled by the `thinking-binding-controls-2026-08-01` header, functions on Claude Sonnet 5.5 and Claude Haiku 5.5 only when thinking is adaptive. To use it on either model, send:

```json
{
  "thinking": {
    "type": "adaptive",
    "block_binding": {"prefix_mismatch_behavior": "drop_block"}
  }
}
```

The header and field then go on each later request in the session. If switching to adaptive thinking is unwanted, the other repair is to strip the named block and all later `thinking` and `redacted_thinking` blocks.